# Worked example: acting on three Claude Code recommendations

A developer on a Max plan, running Claude Code v2.1.305, opens `/usage` and finds three recommendation rows. The same list is available on Pro, Ultra, Team, and Enterprise plans.

```text
40%  Switch from max to high effort · /effort high
30%  Compact before you step away · run /compact
25%  Trim ~/code/api/CLAUDE.md · 49k tokens per request
```

**Reading the shares.** Each row begins with a share of recent usage, never below 10%. Following all three rows does not promise a 95% saving, because a share states how much usage the row applies to. One request can also count toward several rows, and for that reason another list might total more than 100%.

**A first attempt fails.** She presses `f`, the shortcut that applies the recommendations Claude Code can handle. The screen closes with `Nothing was sent. Turn off Remote Control to use fixes.` Remote Control had connected while `/usage` was open. Had it been connected beforehand, the footer would have shown no `f` hint at all. She disconnects Remote Control, runs `/usage` again, and presses `f`.

**What each row gets.**

- The 40% row ends in an `/effort` command with no `run` in front of it, so Claude Code runs `/effort high`.
- The 30% row ends in `run` plus a command, so `f` does nothing for it. She types `/compact` at the Claude Code prompt when she is ready to step away.
- The 25% row has neither ending. Claude gets a step for some rows of this shape and not for others. If Claude shows her a proposed change, she reviews it, and if it shows none, she trims `CLAUDE.md` herself.